**Q: I want to write my own system prompt for an agent on the Claude Agent SDK. Does it need to be wrapped in an object with a `type` field, like the preset one?**

A plain string is all it takes; the object form with `type` set to `"preset"` is how you request Claude Code's preset prompt. In TypeScript, assign the string to `systemPrompt`:

```typescript
import { query } from "@anthropic-ai/claude-agent-sdk";

const customResult = query({
  prompt: "Hello",
  options: {
    systemPrompt: "You are a helpful coding assistant"
  }
});
```

In Python, pass it as `system_prompt`:

```python
from claude_agent_sdk import ClaudeAgentOptions

options = ClaudeAgentOptions(system_prompt="You are a helpful coding assistant")
```

If you set nothing, the SDK has used a minimal system prompt by default since v0.1.0.